**Node and cloud DNS services tested on TCP port 53**

The startup checks of a self-hosted Claude Managed Agents sandbox on Kubernetes try these DNS services when `egress.mode` is `closed` or `gateway`. A sandbox that connects to one of them on TCP port 53 doesn't start.

- NodeLocal DNSCache: `169.254.20.10`
- Google Cloud's DNS: `169.254.169.254`
- Amazon VPC's DNS: `169.254.169.253` and `fd00:ec2::253`
- LocalDNS on Azure Kubernetes Service (AKS): `169.254.10.10` and `169.254.10.11`
- Azure's DNS: `168.63.129.16`